Some organizations want people to work with Claude in Slack channels, where the exchange stays visible to the channel, and not in private messages. On Team and Enterprise plans, an Owner in the Claude organization can arrange that by switching direct messages off. The change covers the organization as a whole. In Claude Tag, this is the Owner's control to allow or disable direct messages (DMs).